Sofia is a platform engineer whose work is spread over several places. Bug reports sit in a ticket tracker, code is hosted on another site, and the company's own data lives in databases built in-house. She asks whether a coding agent can reach those systems or only sees the files in front of it.

Anthropic's webinar "Claude Code: Foundations" covers this question. It teaches connecting Claude Code, Anthropic's agentic coding tool, to existing systems via MCP, which is the means of connection that the webinar uses for outside systems. The examples it names are Jira, GitHub and internal databases. The topic belongs to the webinar's part on scaling from one agent to a fleet, alongside choosing the right model and moving to parallel agent teams. Sofia can watch the hour on demand.